The analysts at a market research firm have months of conversations in Claude Desktop. Their IT lead is switching the fleet to the Enterprise Admin Console, and people keep asking him whether their history will vanish.

Their earlier work stays on each device. With automatic import on, Claude Desktop copies that work on the same device so that it appears under the organization. The control for this is the **Automatically import earlier third-party sessions** switch in the console.

Timing is what the IT lead has to watch. The migration runs only once per device, the next time the app starts after the user signs in to the organization. He should therefore finish the whole console configuration first, and only then invite the analysts to sign in.